Effort, a Claude API parameter, reached developers in two steps. On November 24, 2025, Anthropic launched it in beta for Claude Opus 4.5 as a way to control token usage by trading response thoroughness against efficiency. On February 5, 2026, the effort parameter stopped requiring a beta header and added support for Claude Opus 4.6. From that second date, effort replaced `budget_tokens` as the control for thinking depth on new models.